**Design note: how names, ports and paths line up in the local MCP tunnel setup**

The Docker Compose quickstart for MCP tunnels on Claude Platform (research preview) spreads a few shared values over three files. This note traces them from the private MCP server to the tunnel proxy.

The sample server, `hello_server.py`, is written in Python with the `mcp` package:

```python
from mcp.server import MCPServer

mcp = MCPServer("hello-server")


@mcp.tool()
def hello(name: str = "world") -> str:
    """Say hello to someone."""
    return f"Hello, {name}!"


if __name__ == "__main__":
    mcp.run(transport="streamable-http", host="0.0.0.0", port=9000, stateless_http=True)
```

It offers a single tool, `hello`, over stateless streamable HTTP on port 9000.

In `docker-compose.yaml`, this script runs as the service `hello-mcp`. The image is `python:3.13-slim`, the script is mounted read-only at `/app/hello_server.py`, and the command is `sh -c "pip install --quiet mcp && python hello_server.py"`. It uses `restart: unless-stopped`, as do the `mcp-proxy` and `cloudflared` services.

The service name and the port meet in `config/mcp-proxy.yaml`, where the entry `echo: http://hello-mcp:9000` under `routes` connects the `echo` subdomain to the server. The route refers to the Compose name `hello-mcp`, which differs from the `hello-server` string passed to `MCPServer`. The same file sets `listen_addr: ":8080"` and `tunnel_domain`.

File paths are the remaining shared values. The config's `tls` block names `cert_file: /data/tls.crt` and `key_file: /data/tls.key`, which are container paths. They correspond to the `./data:/data:ro` mount on the `mcp-proxy` service. That service runs the digest-pinned image `us-docker.pkg.dev/anthropic-public-registry/images/mcp-proxy` and receives its config, read-only, at `/etc/mcp-gateway/config.yaml`.